Beekeepers dictate hive inspections into an app, and Claude turns each note into a `log_inspection` call. The developer already has a working tool and wants the smallest change that makes Claude's arguments follow the schema.

That change is strict tool use in the Claude API. It takes two things: a JSON schema in the tool's `input_schema`, and `"strict": true` as a top-level property of the tool definition. The flag sits beside `name`, `description` and `input_schema`.

```json
{
  "name": "log_inspection",
  "description": "Record one hive inspection",
  "strict": true,
  "input_schema": {
    "type": "object",
    "properties": {"hive": {"type": "string"}},
    "required": ["hive"],
    "additionalProperties": false
  }
}
```

On a supported model such as claude-opus-5-6, the `input` of the `tool_use` block strictly follows this schema whenever the stop reason is `tool_use`.